Kenji, who administers tools at an architecture studio, wants to limit who can talk to Claude in Slack and can't find the setting. For Claude Tag, Claude's Slack presence, the control lives in Claude's admin settings.

He should go to **Claude's access > Channels > Slack**, at `claude.ai/admin-settings/claude-tag/channels/slack`, and open the **Advanced** tab. Under **Access**, a toggle controls who in the Slack workspace can use Claude at all. Changing it requires being an Owner of the Claude organization, so if Kenji lacks that role he needs an Owner to do it.

The label he sees depends on the plan. Enterprise organizations see **Restrict to roles with Claude Tag access**, and Team organizations see **Restrict to your organization**. Both are off by default.